**TestDino session assignment through Claude: do I need the person's user ID first?**

No lookup is required if you know their email. The parameter is named `assigneeUserId`, which suggests an ID, but in TestDino's session tools it accepts either a user ID or an email address. The testdino-sessions skill in the TestDino plugin states this directly, and one of its sample requests is "assign a session to alice@example.com". A user ID is equally valid when you have one. For changes to exploratory testing sessions, the skill directs Claude to the `create_session` or `update_session` tool.